Sofia asked her agent for two things in one session. The first prompt refactored a billing file, and she likes the result. The second added tests, which she wants gone. Which point does she go back to?

File checkpointing in the Claude Agent SDK makes each prompt that starts a turn a checkpoint, identified by its user message's UUID. Rewinding to the second prompt's checkpoint keeps the refactor and undoes the tests. Rewinding to the first prompt's UUID would restore the tracked files to their original state and discard the refactor as well.

She needs to have stored a UUID for each prompt, and she passes the second one to `rewind_files()` (Python) or `rewindFiles()` (TypeScript). Files created after that point are deleted and modified files are restored. Changes made through the Write, Edit and NotebookEdit tools are tracked, while subagent edits are not.